**Tokens on runners behind a self-hosted Agent Proxy**

Runner and session tokens in a Claude Tag self-hosted environment are, by default, tied to the proxy when runners sit behind a self-hosted Agent Proxy. Runners are where sessions run inside your network, and the proxy, in public beta, carries the sessions' outbound traffic. The tokens that runners and their sessions hold work only through a self-hosted Agent Proxy for their environment. Not every token on the runner has this limit. Some also work without the proxy, and the secret the runner starts with is one of them.